**Clearing a "paused" flag correctly**

A client that marks dynamic workflow runs as paused in Claude Managed Agents (beta) must not rely on a resume to clear the mark. Runs can end straight from a pause, for example with `timeout_error`, since their lifetime might keep passing while they wait, and no `status_running` precedes that ending. An interrupt sent during a budget pause leaves the mark as it is: the runs are paused already, none of them ends, and no further `workflow_run.status_idle` is sent. Clear the mark on a resume and also on `workflow_run.status_ended`.